Opus 4.5 was the model that Greptile, an AI code review company, ran on at the time of Anthropic's case study. CEO Daksh Gupta gave the company's assessment: "We believe it to be the best coding model for everything we're trying to achieve with detecting bugs and anti-patterns in code." He also said, "The prompt caching works well for our use case, and the integration with MCP has been valuable." MCP stands for Model Context Protocol.